Session transcripts in the Compliance API are served by two endpoint families. The local session endpoints return transcripts of sessions on users' machines, captured while users are signed in with their Claude Enterprise account. The remote session endpoints return transcripts of sessions that run in the cloud in Anthropic-managed environments, with Claude Tag sessions also able to run on a self-hosted runner pool. Both families serve Claude Enterprise data only.